A Messages API response can stop with `stop_reason` set to `tool_use` and carry more than one tool request in its `content`. Every request is a separate `tool_use` block with a distinct `id`, such as `toolu_01`, `toolu_02` and `toolu_03` for lookups of a project's status, a site's weather and a permit's state. Claude Sonnet 5 (`claude-sonnet-5`) was the model in the September 2026 demo that showed this three-call site check. The name for several tool calls arriving in one response is parallel tool use.